**Why an MCP webhook grant can be longer than requested**

Protection from refresh storms is the only sanctioned reason for an MCP server to grant a webhook subscription more time than the client asked for. If the suggestion is impractically short, the server MAY clamp it up to a server-side floor, its minimum TTL. In all other cases the grant SHOULD stay at or below the suggestion, since delivering past the client's expected lifetime is the risk of going over. SEP-3415, the MCP Events Extension proposal created 2026-10-05, names the suggestion `ttlMs` and the grant `refreshBefore`, both exchanged through `events/subscribe`.